A developer who wants to give Claude another instruction partway through a Claude API turn that mixes server tools (run by Anthropic) and client tools (run by your code) has to wait. Let the turn finish, then send the added input as its own user message. The follow-up that resumes the unfinished turn has room for one kind of content only: the `tool_result` blocks that answer Claude's client tool calls.